"MAIN CLAIM: PROVED" at the end of a math-proof siege run signals that the main result of `proof.md` is complete, whether that result proves the claim or disproves it. The only alternative opening is "MAIN CLAIM: NOT PROVED", and the wording must be exact. A dash and a one-clause statement of the claim finish that line, the Status paragraph follows, and the whole reply runs under 200 words. The judge sub-agent answers this way under the FINALIZE BRIEF of `/math-proof:siege`, in the math-proof plugin for Claude Code.